Connectors let Claude Cowork work directly with a user's systems, which makes Cowork more powerful for tasks such as a sales pipeline review. To set them up, the user opens Cowork and navigates to Customize → Connectors. Permissions and access remain under the user's control, so the person connecting a tool decides what Cowork is allowed to reach.